**Q: We need Chat and Cowork unified on for Claude Science. That only affects the people who use Claude Science, correct?**

No. Turning on **Chat and Cowork unified** gives it to everyone with a User, Admin, or Owner role, even members who never use Claude Science.

To leave members out on Enterprise, act first: give them a custom role with the features they need, set their role to **Custom**, and check that none of their custom roles includes **Chat and Cowork unified**.

When you're ready, go to **Organization settings > Capabilities**, make sure **Cloud code execution and file creation** is on, then turn on **Chat and Cowork unified**. If a list of custom roles appears, uncheck any that shouldn't get it. Organizations with zero data retention for Claude Code or HIPAA compliance enabled have their own steps.